The baseline order in Claude API cost optimization ranks the ways of finding cost per task by how cheaply each yields an honest number. History comes first because it is free: usage and cost reports, or logged `usage` objects. A paid baseline run comes second and needs the user's approval. Should the user decline that spend, the baseline is estimated from the code and any bill figure readable off the Console, and it is labeled an estimate.